**Which authentication methods need a model ID entered by hand**

With a helper script, Claude Desktop on 3P finds the models for Claude Models on Google Cloud (Anthropic managed), which is Anthropic's Claude API billed through Google Cloud. The other three methods leave that job to the administrator: in-app Google sign-in (**Interactive sign-in**), and gcloud sign-in or a credentials file (both **Cloud vendor profile**). Each of them needs one or more full model IDs in the Claude API's own form, such as `claude-sonnet-5-5`. In the app these go under **Models**, and in a hand-written configuration the key is `inferenceModels`.